**Can we get Security posture attestation changes into our SIEM?**

*Our security team wants an alert trail whenever someone updates an attestation on Claude's Security posture page. Is there an event for that, or do we have to screenshot the page?*

There is an event for it. The Compliance API's Activity Feed, the log of activities in your organization, records changes to attestations on the Security posture page. An attestation is the value your organization records for a security control, such as Completed or Accepted risk. These changes appear as activities whose `type` is `org_security_control_attestation_updated`, and you can ingest them into a security information and event management (SIEM) system. In your SIEM pipeline, match on that type string to separate attestation changes from other feed activity. The feed does not capture every change, so treat it as an event stream rather than the current state.